Two numbers guide the output limit for Claude Opus 5.6: 64,000 as a starting value for work other than agentic coding at `xhigh` or `max` effort, and 128,000, the model's maximum, for agentic coding. Both are large enough that the response should be streamed. The limit needs this headroom because thinking is deducted from it whether or not the thinking content comes back. The Messages API names it `max_tokens`; C# and Go write `MaxTokens`, while Java and PHP write `maxTokens`.